Going through an older copy of the Model Context Protocol (MCP) TypeScript types, Luis, who maintains a code generator, finds a tool call whose parameter object has no name of its own. He wants to know whether the copy is broken or simply written in an earlier style.

It is the inline style that SEP-1319, the MCP proposal created on 2025-08-08, replaced. In that approach the RPC method definition held the full structure of its parameters:

```ts
export interface CallToolRequest extends Request {
  method: "tools/call";
  params: {
    name: string;
    arguments?: { [key: string]: unknown };
  };
}
```

Here `name` and the optional `arguments` sit directly inside `params`. SEP-1319 moved them into a named schema, `CallToolRequestParams`. The JSON payloads are identical under both structures, but tools that parse the specification to generate code or documentation, like the one Luis maintains, are among the things primarily affected.